After a long afternoon session, Mei notices that Claude Code is using far more memory than she expects on her laptop. She wants to report the problem with evidence beyond a screenshot of her system monitor.

Claude Code has a command for diagnosing high memory usage: `/heapdump [--with-text]`. It writes a JavaScript heap snapshot and a memory breakdown to `~/Desktop`, or to the home directory if that folder doesn't exist. Mei types it in full, because it is hidden from the command menu:

```
/heapdump
```

The files it produces need different handling. When reporting the memory issue, Mei attaches only the `-diagnostics.json` file. The `.heapsnapshot` file stays on her machine and must not be shared, because it can contain her full conversation and her credentials.